Registrant operations on the Zoom API have two daily limits of their own, according to the rate-limits reference in the Zoom Plugin, a partner-built Claude plugin in Anthropic's knowledge-work-plugins repository. Registrant Addition is limited to 3 per day per registrant. Registrant Status Updates are limited to 10 per day per registrant. Both limits reset at 00:00 UTC.